An engineer on a travel-booking startup's operations team writes a script that compares the agent settings she sent with the settings the API returns. It keeps flagging a difference: each per-tool override comes back with a field she never supplied.

That is expected in Claude Managed Agents. In the `configs` array of the prebuilt `agent_toolset_20260401`, each entry overrides the defaults for one built-in tool, and its `type` carries the same value as its `name`. Requests may omit `type` because the server infers it, while responses always include it. She can send:

```json
{ "name": "web_fetch", "enabled": false }
```

and the returned entry will include `"type": "web_fetch"`. To quiet her comparison, she can either ignore `type` or send it herself:

```json
{ "name": "web_fetch", "type": "web_fetch", "enabled": false }
```